A system prompt, some tool descriptions, docs and tests contain enough to generate plausible test inputs for a Claude application, but inputs produced from those alone turn out simplistic. Correcting them later takes more of the developer's effort than writing cases by hand would have taken. That trade-off explains why `/claude-api build-eval` keeps codebase synthesis as its last resort, below production logs, bug reports and hand-written examples in fidelity.